**Q: Back in early 2025, did you have to pick between a quick Claude model and a reasoning one? I'm writing a retrospective on our chatbot and can't recall what we had.**

With Claude Sonnet 3.7, you didn't have to switch models to get either behavior. Anthropic launched it on February 24, 2025, and at the time called it its most intelligent model yet. The single model could work in two ways: it could produce near-instant responses, or it could use extended thinking and show its reasoning step by step. The launch tagline was "One model, two ways to think." For your retrospective, tie the "most intelligent" label to that February date, because Claude Opus 4 and Claude Sonnet 4 launched later, on May 22, 2025.